**Q: If I run `/ip-legal:takedown` with no flag, it defaults to drafting a takedown notice, right?**

No, there is no default mode. The takedown skill in the ip-legal plugin of Anthropic's anthropics/claude-for-legal repository tells Claude to ask once when no flag is passed: "Are we sending a DMCA takedown, triaging one we received, or drafting a counter-notice?" The three choices in that question match the skill's three modes. `--send` drafts a §512(c)(3) takedown notice. `--respond` triages a takedown that someone sent you. `--counter` drafts a §512(g)(3) counter-notice. Passing the flag up front selects the mode directly:

```
/ip-legal:takedown --send
/ip-legal:takedown --counter
```